**Q: A friend told me that with the ZipRecruiter plugin, every single application gets finished inside the Claude chat, no matter who posted the job. Is that true?**

Not for every job. The ZipRecruiter plugin's listing in the Claude marketplace describes the usual path this way: once you find a job you like, you sign in to your ZipRecruiter account, or create one, and apply right in the chat. The exception is jobs hosted on a company's website. For those, the listing says, "you'll finish applying on their site." So where an application ends depends on where the job is hosted. Some are completed in the conversation with Claude, and others are completed on the hiring company's own website.